**Q: I'm new to all this. I see that Claude can hook up to an unlisted MCP server either through a web address or through something installed on my machine. How do I know which one I want?**

Look at where the work lives. For a Model Context Protocol (MCP) server that isn't in Claude's Connectors Directory, a custom connector added by URL suits internet-hosted services and public APIs. A desktop extension, which runs the server on your own computer in Claude Desktop, suits three situations: access to local files or tools, sensitive enterprise data, and work that needs offline capability. So a hosted service with a public API is a case for the URL route, and giving Claude access to files on your laptop is a case for a desktop extension.